A reading interventionist has always written friendly little notes beside the help on her handouts, inviting students to lean on it when they need to. She wonders whether those notes should carry over when Claude adapts a lesson for her group of struggling readers.

According to the output contract of the `k12-lesson-differentiation` skill, in Anthropic's `anthropics/k12-teacher-skills` GitHub repository, they should not. The skill builds below, at and above proficiency-level versions of a lesson, and on below-tier documents (the student pages for the below-level group) it tells Claude to avoid phrases like "Use this if you need it" or "Here is a sentence starter". The contract's reason is that such wording names the support as a crutch.

The help itself stays. A sentence support simply appears as part of the task layout, with no remark beside it suggesting that only some students would reach for it.